Two IDs are printed in a terminal at a bike-share company: one for an assistant's definition and one for its workspace configuration. The developer now wants something actually running that can take on a station-usage script, and he guesses both IDs go in parameters ending in `_id`.

What he needs in Claude Managed Agents, a beta feature, is a session: a running agent instance inside an environment, working on a specific task. A session references one agent (model, system prompt, tools) and one environment (the sandbox). In Python, where `agent` and `environment` are the objects returned by `client.beta.agents.create` and `client.beta.environments.create`:

```python
session = client.beta.sessions.create(
    agent=agent.id,
    environment_id=environment.id,
    title="Station usage script",
)

print(f"Session ID: {session.id}")
```

His guess is half right. The agent's ID goes in `agent`, and only the environment's parameter is `environment_id`. The resulting `session.id` is used to stream and send events.